A homework helper for history students needs footnotes. Its developer has been prompting Claude to type links in brackets and parsing them with regular expressions, while also hunting for a switch that turns on sourcing.

No switch is needed with the web search tool on the Claude Messages API, because citations are always enabled for it. They appear in the `citations` array of `text` blocks, each with the type `web_search_result_location` and four fields. The `url` and `title` identify the cited source, and `cited_text` quotes up to 150 characters of the cited content. The `encrypted_index` is a reference that has to be passed back in multi-turn conversations.

The app can build each footnote from `title` and `url` and show `cited_text` as a hover preview. When a student asks a follow-up question, the app returns the earlier blocks with `encrypted_index` intact.